When a container restart loses a pending `/loop` wakeup or scheduled task, a Claude Code cloud session can stay asleep. Version 2.1.290 had a fix for this, but it was later withdrawn, leaving Claude untold and the session asleep. Also withdrawn was a 2.1.281 change to the auto mode denial message, which had said that a denial applies to the outcome rather than just the exact command. Both reverts shipped in Claude Code 2.1.293.